**Diagnosing Claude Tag by its reply to a teammate**

The exact text of Claude's reply is the diagnosis when Claude Tag answers you in a Slack channel but not a teammate. Have the teammate mention `@Claude` themselves and report what comes back. A message about permissions or access means the organization restricts who can use Claude through the member access setting. No reaction and no reply at all is unusual in a channel where Claude works for you. Send the exact channel and person to the Claude admin, who manages the organization's claude.ai account.